**`default_config` of `agent_toolset_20260401`**

`default_config` is the optional object on `agent_toolset_20260401`, the built-in toolset of Claude Managed Agents, whose settings apply to all tools in the set. It has two fields. `enabled` says whether tools are available to Claude by default and is true when not specified. `permission_policy` sets the default policy on whether tool calls are auto-approved or require confirmation. The agent is created through `POST /v1/agents`, which is in beta and needs the `managed-agents-2026-04-01` header value.

```json
{
  "type": "agent_toolset_20260401",
  "default_config": {
    "enabled": true,
    "permission_policy": {"type": "always_ask"}
  }
}
```